**When does the self-hosted Agent Proxy drop `Authorization`?**

For a Claude Code session's own `Authorization` header, the proxy removes it in these cases:

- On any plain HTTP request.
- On requests to `anthropic.com`, `claude.ai`, `claude.com`, and their subdomains, with `api.anthropic.com` as the exception.
- On requests to github.com, its subdomains, and the hosts GitHub uses for user content and for its container registry.
- By default, on requests to which the proxy adds a saved credential.

If you configure the proxy to strip `Authorization`, it also removes the header on every request it decrypts, and runners then need to register directly. Where the header isn't removed, the proxy forwards it only to the request's own host.